Three to five lines is the length set for a sales call summary, and each item in it should either alter the owner's next move or account for why the deal might not close. The summary can be that short because the full transcript is still available, while the summary is the part people read. Claude gets this instruction from the crm-autopilot skill in Anthropic's small-business plugin.